**`email_received` listeners**

`email_received` is the event that triggers a listener (event-driven TypeScript script) when a new email arrives in the email-agent demo of Anthropic's claude-agent-sdk-demos repository. The handler receives the `Email` object and the `ListenerContext`. The demo's urgent watcher lowercases the subject, stops unless it contains "urgent" or "asap", and otherwise sends a high-priority notification.

```typescript
export async function handler(email: Email, context: ListenerContext): Promise<void> {
  const subject = email.subject.toLowerCase();
  if (!subject.includes("urgent") && !subject.includes("asap")) return;

  await context.notify(`Urgent email: ${email.subject}`, { priority: "high" });
}
```